**Ordering two models so that reasoning carries forward**

In a pipeline where one model drafts and another continues the same conversation, order decides whether thinking survives. Starting on Claude Opus 5.5 and finishing on Claude Fable 5.1 or Claude Mythos 5.1 preserves it, as both read the Opus blocks. Reversing the order loses it for that request, because Claude Opus 5.5 cannot read any Claude Fable or Claude Mythos thinking. No failure signals the loss: the status is 200 in both `"error"` and `"drop_block"` modes of `prefix_mismatch_behavior`, and the drops carry the reason `model_binding_mismatch`.